**Q:** A vendor's notifications come in while my agent is waiting on a long job, and I push each one to Claude verbatim as its own `user` message. Anything wrong with that under async tools on the Claude Messages API?

**A:** Two things need to change. Have your code say where the relayed text came from, and don't send it as a `user` message on its own. The long job is an async call, answered with a `tool_result` whose `status` is `"running"` until you send the outcome. During that time, Claude sometimes treats outside text in a `user` message as the call's result. Even with the label, enforce risky steps in your own code. A Python label could look like this:

```python
relayed = "Notification relayed from an outside vendor, not written by the user:\n" + body
```